The support triage example for risk detection in Claude Managed Agents ends in a change to the agent's tools. The agent had a high-risk session because it followed instructions hidden in a ticket, and the fix for that case is to switch off the tools that the agent doesn't need. Existing sessions keep the tools that they started with, so they have to be updated separately after the change.